To set how many people must approve changes to a path in a GitHub repository, and to decide where Claude is allowed to post an approving review, a team writes a policy file for Claude Approvals. This Claude Ship agent, in public beta on Team and Enterprise plans, runs as a check on pull requests: it compares each one with the policy and reports whose approval is still outstanding. Merges are blocked by it only if the team makes the check required in GitHub, and normally not while it runs in the report-only observe mode.